A freelancer is handing a ski resort's snow-report agent over to the resort's own staff. The handover note has four blank lines about the state-change notifications: release stage, platforms, required header, and what becomes of old conversations.

The notifications are webhooks in Claude Managed Agents, and the lines fill in as follows:

- **Release stage:** beta.
- **Platforms:** the Claude API and Claude Platform on AWS, with beta status on both.
- **Beta header:** `managed-agents-2026-04-01`.
- **Old conversations:** a session is a stateful resource, so its transcript persists until someone deletes it.

The last line connects to zero data retention (ZDR). The feature is not eligible for ZDR, and the one exception is self-hosted Managed Agents under Legacy ZDR. If the resort wants last season's transcripts gone, its staff have to delete them; the transcripts stay until they do.